**Standard tier versus high-resolution tier: a comparison for Claude image coordinates**

Each Claude model belongs to a resolution tier, and the tier sets two ceilings for incoming images. One is the longest permitted side. The other is the visual token budget, where a visual token corresponds to a 28×28 pixel patch.

| | Standard tier | High-resolution tier |
|---|---|---|
| Maximum edge length | 1,568 px | 2,576 px |
| Visual token budget | 1,568 tokens | 4,784 tokens |
| 1075×1520 scan (2,145 tokens) | resized to 924×1307 | not resized |

**What the tiers share.** The rule is identical on both: Claude settles on the largest size that preserves the aspect ratio and satisfies the edge limit and the token limit together. Meeting one limit is not enough.

**Where they differ.** The last row is an A4 page scanned at 130 DPI. A standard-tier model shrinks it although neither side reaches 1,568 px, because 2,145 tokens is more than the 1,568 allowed. A high-resolution-tier model has room for 4,784 tokens and keeps the scan at full size, so the coordinates it returns apply directly to the 1075×1520 file. Switching a pipeline from one tier to the other can therefore change the pixel space that the coordinates refer to.

**What it means for small targets.** Small elements lose precision when an image is scaled down, so a high-resolution-tier model is one remedy for fine targets. Cropping is the other: send only the region of interest, then offset the returned coordinates by the crop's origin. With either remedy, inspect sample results visually before processing at scale, because Claude's spatial reasoning has limits.